Dev, a research assistant at a university lab, wrote permission rules months ago saying which websites Claude Code may and may not fetch. After turning to the sandbox for shell commands, he notices that a command reaches one of those sites although he never listed it in the sandbox's network configuration.

His permission rules can explain it. Rules of the form `WebFetch(domain:...)` come in allow and deny variants, and when they apply to the sandbox, Claude Code adds their domains to the sandbox's lists. Domains from allow rules join `sandbox.network.allowedDomains`, which pre-allows outbound traffic from sandboxed commands. Domains from deny rules join `sandbox.network.deniedDomains`, which blocks it.

This carry-over happens only when the rules apply to the sandbox. To understand what a sandboxed command can reach, Dev reviews his `WebFetch(domain:...)` rules together with both `sandbox.network` lists.